A Datadog monitor definition, made of `type`, `query`, `name`, `message` and `options` such as `thresholds`, `notify_no_data` and `renotify_interval`, can be checked before anything is created by sending it to `POST /api/v1/monitor/validate`. Creating the monitor uses an identical body with `POST /api/v1/monitor`. Later edits do not need the whole definition: according to the datadog-api skill in Anthropic's claude-tag-plugins repository, just the changed fields are sent to `PUT /api/v1/monitor/{id}`.